**Long-running agent on Claude Sonnet 5. Which way of managing context actually cut the bill?**

The prune and compaction did, and context editing did not. Anthropic tested all three on the long variant of its issue-triage job on Claude Sonnet 5. The baseline had prompt caching and input trimming (image resizing and tool search) enabled and cost $1.09 USD a run. Each lever was added to that baseline by itself:

| Lever added | Cost against baseline |
| --- | --- |
| Prune (rewriting oversized search results) | 39% less |
| Compaction | 32% less |
| Context editing | 4% more |

Anthropic treats any shift under 10% as no change, so context editing was effectively neutral on this job. Every figure is a mean of three runs at list prices, with thinking left at its default.